**Doesn't separating our customers' Claude API traffic mean handing Anthropic a list of who they are?**

It doesn't. The Claude Platform feature that does this separating is the user profile, a record that represents one end customer, and you can create and use one without giving Anthropic any identifying information about that customer.

The profile lets Anthropic distinguish that customer's API traffic from two other things: your organization's own usage and the traffic of your other end customers. This matters when Anthropic takes a safety enforcement action. A restriction or a ban can be applied to the single user profile instead of to your whole organization.